While tracing how customer memory works, a new engineer on a retail team searches the shopping assistant's folders and then the back-office assistant's folders, wondering where the code both of them depend on is kept.

In the `anthropics/commerce-agents` repository, that shared code lives in the `commerce-common/` directory. It is the pip package `commerce-common`, imported in Python as `commerce_common`, with a hyphen in the package name and an underscore in the import name. It holds what the shopping role and the merchant role have in common: config, fencing, memory, skills, grounding, presentation, the executor frame and events.

```python
import commerce_common
```

Role-specific pieces, such as each agent's types, prompt and tool contracts, sit elsewhere, in `shopping-agent/core/` and `merchant-agent/core/`.